**How does Claude know which key goes with which system?**

Sanjay, an engineering manager, has connected both an issue tracker and a data warehouse for Claude to use from Slack channels. He is drafting a note telling teammates to name the right key in each request.

The note is unnecessary, because Claude Tag picks the credential by destination. Each credential has a rule, its allowed websites. Agent Proxy, the network boundary between Claude's sandbox and outside systems, checks where an outbound request is going. When the destination matches a credential's allowed websites, the proxy attaches that credential and forwards the request. The credential isn't placed in the sandbox.

One exception matters: an allowed domain can take priority over a federated connection. In that case a request using a method and path the domain entry allows is forwarded without a credential. A blocked domain that applies to the channel can also stop the request.